Which credential a Zoom Meeting SDK Web Client View join needs depends on the situation, as the Zoom plugin's Client View skill lays out. Starting as host calls for the host's Zoom Access Key, passed as `zak`. Where registration is required, the registrant token goes in `tk`. Webinars need the user's email in `userEmail`. From March 2026 onward, the App Privilege Token is required, under the name `obfToken`. All four are string parameters of `ZoomMtg.join()`, set on the object that holds the join options.

```javascript
if (zak) joinPayload.zak = zak;
if (obfToken) joinPayload.obfToken = obfToken;

ZoomMtg.join(joinPayload);
```